The Managed Agents MCP connector passes W3C trace context to the Model Context Protocol (MCP) servers it connects, and so does the Messages API's MCP connector. With either one, the Claude API puts a `traceparent` in `params._meta` of requests such as `tools/call`, so the server can nest its OpenTelemetry spans under the API's. The value is sent when your request includes a `traceparent` header or when a destination (an OTLP endpoint you registered for API spans) receives the request's spans.